An instructor is preparing an evening class where students build a poetry-feedback bot by running examples from the Claude Platform docs. Each student has a key, and the instructor wants to tell them which examples need edits.

Everyone first sets `ANTHROPIC_API_KEY` to a Developer API key, the secret created in the Claude Console. SDK samples, CLI samples and cURL samples that send `x-api-key` all read that variable. cURL samples written for CLI sign-in fetch a token instead, so this header:

```
Authorization: Bearer $(ant auth print-credentials --access-token)
```

becomes:

```
Authorization: Bearer $ANTHROPIC_API_KEY
```

Key scope adds one more condition. A student whose key is scoped to the organization must name a workspace, through the `anthropic-workspace-id` header, in every Claude API sample of any kind.